**`support_contact_mode`**

The `support_contact_mode` update records a change to an organization's support contact routing mode setting. It is an entry in the `updates` array of a `claude_organization_settings_updated` activity, available through the Compliance API at `GET /v1/compliance/activities`. `current_value` (immediately after the change) and `previous_value` (immediately before) are optional, and each is `"ai_support_only"`, `"human_support_restricted"`, `"unspecified"` or null.

```json
{
  "type": "support_contact_mode",
  "current_value": "human_support_restricted",
  "previous_value": "ai_support_only"
}
```